**Q: I'm writing a new ecosystem test project for the Anthropic TypeScript SDK and left `@anthropic-ai/sdk` out of its `package.json`, figuring the runner supplies it. Did I get that right?**

Yes. A project must not list `@anthropic-ai/sdk` in `package.json`. The runner installs in two steps: first it does a frozen install from the project's lockfile, and then it adds the packed SDK, `../.pack/anthropic-ai-sdk.tgz`, on top. As a result, the lockfile never pins a previous build of the SDK.

For the dependencies the project does list, pin every one to an exact version and commit the lockfile.